**Q: Counting things in a photo seems so easy. Surely a one-line question is enough for Claude?**

It may not be. Simple prompts are a pitfall when you use Claude's vision capabilities. An example in Claude Academy's "Claude with Amazon Bedrock" course, which doesn't name a model version, shows it with a photo of 12 marbles. Claude's reply was "I count 13 marbles in this image", which was wrong. Given a step-by-step counting prompt instead, Claude replied "I count 12 marbles in this image", the correct answer.

The better prompt told Claude to identify each marble one at a time and assign it a number, then verify the total using a different counting method. Give image tasks the same structured prompting you would give text tasks, even when they look trivial.